# How to handle Claude Code's own HTTP requests in a mod

A Claude Code mod (a plugin with a JavaScript or TypeScript hooks module) can see the requests Claude Code sends, including model requests, in an `http.fetch` hook. The snippets below belong in the body of that hook, where `e` is the event and `next` passes it along.

**Before you start.** You need Claude Code v2.1.321 or later for these events and their fields. If the built-in guard is loaded, your hook receives none of them unless your mod counts as your organization's.

**1. Separate engine requests from mod requests.** A request that Claude Code made carries a `next.origin` of `{ plugin: 'engine', tier: 'core' }`. A mod's `$.http.fetch` call doesn't carry that marker.

```js
const fromEngine =
  next.origin.plugin === 'engine' && next.origin.tier === 'core';
if (!fromEngine) return next(e);
```

**2. Read the request body.** When `e.init.compress` is set, Claude Code compresses the body after your hook has run. What you find in `e.init.body` is the uncompressed form.

**3. Turn compression off if you need to.** Clear the field on the event you forward, and the body goes out uncompressed:

```js
return next({ ...e, init: { ...e.init, compress: undefined } });
```

**4. Inspect the response.** The `value` that `next(e)` resolves to has `isStreaming` set to `true`, since Claude Code reads the response body itself. As a result `value.text` is empty, so use `value.status` and `value.headers`.

**5. Supply your own answer.** To respond with `text` of your own, return a `value` that has no `isStreaming` field.